A business's system prompt, tool definitions, MCP server definitions, and output schemas don't appear in the readable prompt and response copies that a customer's own bucket receives for Claude Platform traffic. Tool calls and their results do appear. The omission of those four items is a rule of Transcripts in Enterprise Frontier Safeguards (EFS), and it is stated for Claude Platform.